**Q: Managed settings warnings in Claude Code 2.1.290: what are they?**

Claude Code 2.1.290 added two of them. The first appears when a managed settings file is a link to a file that sits outside the managed settings folder. The second shows up in /status and in doctor, and it appears when managed settings ignore sandbox allowRead paths or allowed domains that a user configured. If you set allowRead paths or allowed domains for the sandbox yourself and suspect they aren't being applied, /status and doctor are where Claude Code 2.1.290 reports that managed settings are ignoring them.